**Q: I've done HMAC webhook checks before. For Zoom, I believe the timestamp is signed along with the body, rather than the body alone. Have I got that right?**

Yes. The webhooks preflight runbook in the Zoom plugin, from Anthropic's knowledge-work-plugins repository, gives this formula:

```text
payload = "v0:" + x-zm-request-timestamp + ":" + raw_body
expected = "v0=" + HMAC_SHA256(webhook_secret, payload)
```

The signed payload joins the prefix `v0:`, the value of the `x-zm-request-timestamp` header, a colon and the raw request body. You compute HMAC-SHA256 over that string with your webhook secret and prepend `v0=`. Note that the payload prefix ends in a colon while the expected signature's prefix ends in an equals sign. The result is what you check the `x-zm-signature` header against.